**Q: Honestly, I only use AI to punch up headlines and kick around ideas. What does Austin Lau, the Anthropic marketer who builds with Claude Code, think people like me are missing?**

He thinks that pattern is common. "Most marketers probably approach AI in the same way, where they just see it as a way to help streamline things like writing copy or brainstorming," Lau, a growth marketer at Anthropic, said in the company's January 26, 2026 article. What they lack, in his view, is a closer look at their own process: "But they haven't really thought through what are the actual areas that they can truly embed tools like Claude into their workflow." Lau himself built a Figma plugin and a Google Ads copy workflow with Claude Code.